**Mac folder permission prompts that returned after updates**

Henrik keeps his thesis code in `~/Documents` on a Mac and installed Claude Code with the native installer. He granted folder access once, yet macOS asked again after an update.

His tasks run as background sessions, managed in agent view (research preview). On macOS, the background session host is its own process and requests access to protected folders separately from the terminal. Before Claude Code v2.1.295, sessions that restarted together after an update could run their host processes from the binary's own path. macOS can list that path as a separate entry, so the prompts could come back.

Version 2.1.295 made those processes run from the same `~/.local/share/claude/ClaudeCode.app` folder, on macOS with the native installer. If Henrik still sees `Operation not permitted` after an update, he should look for a new entry in System Settings under Privacy & Security > Files and Folders and grant it access.